An SMS-reminder agent for a dental office keeps getting "invalid key" errors from its messaging provider, which reads the key from a form field in the request body. The developer added the key by hand in the Console and has checked it twice.

The cause is a default in Claude Managed Agents. The key is an `environment_variable` vault credential: the sandbox holds a placeholder, and `injection_location` decides whether the real secret replaces it in headers, bodies or both. Credentials created in the Console are header-only by default, unlike the API, where omitting the field enables both. The placeholder in the form field therefore passes through literally, and the provider rejects it with its own authentication error. A JSON body field would fail the same way.

There are two fixes. Tick body injection in the Console form, or `POST` the credential with:

```json
{"injection_location": {"body": true}}
```